**Design note: the three-step async tools client and its limits**

Async tools in Claude Managed Agents (beta, header `managed-agents-2026-04-01`) allow a slow custom tool, meaning one that your own code executes, to run while the conversation continues. The Python SDK tutorial client organizes this as three steps.

1. **Start.** When the call's `agent.custom_tool_use` event shows up on the session's event stream, begin the tool in the background.
2. **Talk.** Send the agent a `user.message` while the work proceeds.
3. **Report.** Send a `user.custom_tool_result` once the outcome is ready.

Steps one and two share a branch of the event loop, where `send_message` is a helper that sends a `user.message` event:

```python
case "agent.custom_tool_use" if event.name == "deploy":
    threading.Thread(target=deploy, args=(event.id, event.input)).start()
    send_message("While that runs, draft the release note.")
```

Step three happens inside the thread's `deploy` function:

```python
client.beta.sessions.events.send(
    session_id,
    events=[
        {
            "type": "user.custom_tool_result",
            "custom_tool_use_id": call_id,
            "content": [{"type": "text", "text": text}],
            "is_error": is_error,
        },
    ],
)
```

Here `call_id` is the `event.id` handed to the thread, and `text` and `is_error` describe how the deploy went.

**Assumptions.** The program is written for a narrow case: a single `deploy` call, no budget, and no other call waiting on you.

**Moving to a real application.** Two changes are needed. The `run_deploy` function, a stand-in that sleeps for 2 seconds and returns "Deployed to staging.", gives way to your own deployment code. Failure handling has to be added too, for example for an event stream that ends early.